Missing results, a rejected submission or odd behavior from a bulk Claude job can be checked against a short list of causes. A duplicated `custom_id` or an unsupported model in any request is one. A batch that was canceled is another, as is one created 29 or more days ago by its `created_at` timestamp, whose results are no longer downloadable. Size is the last: a submission to the Message Batches API larger than 256 MB might be answered with status 413 and `request_too_large`.